`tinyphone-family-members` is a skill in the Tinyphone plugin for Claude, which limits the apps on a kid's or a parent's iPhone. The skill is about the people who manage a family's phones in Tinyphone. The marketplace listing names a second parent, a grandparent or a sitter helping, and says the skill covers their roles and inviting someone.